# Troubleshooting sub-agents in the Claude Agent SDK workshop (Python)

These entries apply to Anthropic's `anthropics/agent-sdk-workshop` repository, where each breakout enables sub-agents (specialists to which the main agent delegates) from a shared library.

## The runner prints a warning about tool categories

**Cause.** A sub-agent can declare the tool categories it needs in order to be useful. It does so in `SUBAGENT_REQUIRES`, a `dict[str, list[str]]` that maps each sub-agent name to a list of categories. The warning appears when a sub-agent with listed categories is enabled while those categories are not.

**Severity.** The warning is non-fatal and serves only as a heads-up.

**Fix.** Enable the categories that the sub-agent lists. If you wrote the sub-agent and it really depends on no tools, give it an empty list instead:

```python
SUBAGENT_REQUIRES: dict[str, list[str]] = {
    ...
    "translator": [],
}
```

Declaring dependencies here is optional.

## The main agent does not have your new sub-agent as an option

**Check.** Look at the `SUBAGENTS` list in the breakout's `config.py`. A sub-agent is enabled by naming it there:

```python
SUBAGENTS = ["researcher", "translator"]
```

Re-run the breakout after the edit. The main agent then has the sub-agent as a choice when it calls the `Task` tool, which is how it delegates.

## The sub-agent lacks a tool you meant it to have

**Check.** Inspect the `tools` field of the sub-agent's `AgentDefinition`, which lists the tools that this sub-agent can use. In the workshop the names follow the form `mcp__category__tool`, with double underscores between the parts. To grant entire categories without typing every tool name, use the workshop's `_tools_for(...)` helper.